A contractor building an expense-tracking product has reached the stage of setting up his application on Intuit's side, and he wants to know what help exists for making one, looking at it and changing it later. The Intuit Developer plugin in the Claude marketplace includes app setup in its onboarding flow for a first QuickBooks API call, and it lists three tools with "app" in their names:

```
Intuit_developer_app_create
Intuit_developer_app_read
Intuit_developer_app_update
```

The endings match his three needs: create, read and update. All three share the prefix `Intuit_developer_app_`, which makes them easy to pick out among the plugin's 12 tools. The contractor gets them by adding Intuit Developer to Claude through the "Add to Claude" link on its listing.